Priya, a freelance bookkeeper, keeps opening the same reference website from Claude's answers on her Android phone. Each time she taps, the app checks with her first. She would like to skip that step for this one site.

What she is tapping is a link card, a card in Claude's answer that points to a website. In the Claude iPhone and Android apps, tapping a link card asks before it opens the link outside the app, so the prompt she sees is the normal behavior. Android has an exception that fits her case: a site that the user chose to remember opens without asking. Once Priya chooses to remember the reference site, its link cards open directly. Anthropic's changelog states this exception for Android.